**Desktop extension listings in the Claude directory**

Desktop extension listings in the Claude directory are deprecated, and the directory no longer accepts MCPB submissions. MCPB stands for MCP Bundle, a zip archive with the `.mcpb` extension that contains a local MCP server and a `manifest.json`. The way such a bundle reaches people is direct: users install the `.mcpb` file themselves in Claude Desktop.